"Address restrictions aren't switched on yet, so the token that edits them is harmless," says a developer on a pet-adoption matching app, leaving it in a shared notes file.

The token is dangerous in both states. With the IP allowlist Admin API (beta, header `admin-ip-allowlist-2026-10-22`), a credential that can replace the list can widen it to admit every IPv4 address. It can also block every system the allowlist covers except its own, and in a Claude Console organization that includes production API traffic.

While the allowlist is off, a stolen credential can change the list from any address. Whatever it saved applies when someone turns the allowlist on in settings. The team should move the token out of the notes file and review every range before turning the allowlist on. `GET /v1/organizations/ip_allowlist` returns those ranges in `ip_ranges`.